Version numbers for the native Zoom Video SDKs on Android, iOS and macOS run in their own streams, and one Zoom package does not follow them. That package is the Unity wrapper, whose versioning is independent of all three native streams. The point is made in the compatibility notes of the Unity versioning reference, part of the video-sdk skill in the partner-built Zoom plugin in the anthropics/knowledge-work-plugins repository.